A business school lecturer is preparing a class on product strategy and needs an executive's own words about rebuilding a product for AI instead of patching it. Daniel Lereya, chief product and technology officer at monday.com, offers such a statement in an August 2026 claude.com article. He called the shift to an agent-first product "one of the most significant decisions we've made as a company." In his account, "It meant fundamentally reimagining what the platform should do, not just adding AI to existing workflows." Lereya also described the goal: monday's vision is to be the place where people and AI agents work together seamlessly. He named Anthropic and Claude as trusted partners in helping monday bring that vision to life.